In the onboarding notes for a translation agency's quoting tool, someone wrote "always use the dated model name" with no reason attached. A junior developer wants to understand the rule, and why some Claude model names end in a date while others do not.

Three ideas are involved in Claude model naming: model IDs, aliases and pinned snapshots. How they work is explained on the Model IDs and versioning page at https://platform.claude.com/docs/en/about-claude/models/model-ids-and-versions, which is the reading to link from those notes.

Claude Haiku 4.5 makes a compact example. On the Claude API, `claude-haiku-4-5-20251001` is the model ID of a pinned snapshot, and `claude-haiku-4-5` is a convenience alias that resolves to it. IDs can also vary by platform: on Claude Models on Google Cloud (Google managed), the same model is `claude-haiku-4-5@20251001`.